`invalid_request_error`, with status 400, is what Claude Sonnet 5.6 returns when a Messages API request tries to turn thinking off. Two settings trigger it: `thinking={"type": "between_tools"}`, carried over from Claude Sonnet 5.5, and `thinking={"type": "disabled"}`, carried over from Claude Sonnet 5, 4.6, 4.5 or 4, or from Claude Haiku 5.5 or 4.5. For the second setting the message reads:

```text
"thinking.type.disabled" is not supported for this model. Use "thinking.type.adaptive" and to minimize thinking, set "output_config.effort" to "low".
```